An aquarium care app on `claude-sonnet-5-6` streams chat answers and also makes non-streamed calls for weekly tank summaries. The developer needs to know, in both paths, where to read whether past reasoning was discarded.

The Claude API reports this in `input_transformations`, an array of thinking blocks that it dropped or let through although they were invalid. An empty array means that neither happened. It is returned when the request carries the beta header `anthropic-beta: thinking-binding-controls-2026-08-01` and the model supports thinking.

Its location depends on the call. A non-streamed response has it beside `usage`. A stream has it inside the `message` of the `message_start` event. One exception applies: after a mid-stream fallback, the final `message_delta` event carries the array that counts, so read that one instead.

```json
{
  "input_transformations": [
    {
      "type": "thinking_dropped",
      "path": "messages.1.content.0",
      "reason": "prefix_binding_mismatch"
    }
  ]
}
```